**Q: I pasted my token into the authorization header of my Claude custom connector and the server rejects it. Doesn't Claude add "Bearer" for me?**

Under **Request headers** in the **Add custom connector** dialog, it doesn't. Claude sends the value exactly as you typed it, with no authentication scheme or other prefix.

| You enter | Claude sends |
| - | - |
| `Bearer your-token` | `Authorization: Bearer your-token` |
| `your-token` | `Authorization: your-token` |

Most servers that use bearer tokens reject the second form. Enter `Bearer `, including the space, followed by your token. Since headers can't be edited after a connector is added, remove yours and add it again with the full value. The exception is a dialog that shows **Send as**, where choosing **Authorization: Bearer** adds the scheme.